**Change request: workspace settings that permanently enable Access Transparency**

**Summary of change.** Adopt Enterprise Frontier Safeguards (EFS), a beta feature, and adjust selected workspaces on Claude Platform on AWS and on Claude Platform.

**Prerequisite reading for approvers.** Accepting the EFS terms affects more than the target workspaces, so read the main changes before approving. Access Transparency can't be switched off after it's on, the Compliance API turns on and records activity, and Anthropic can copy data to the company's storage.

**Term used below.** Access Transparency is a record of Anthropic personnel access to the data that the feature covers. It turns on for a single workspace at a time.

**Proposed actions and their side effects**

| Action | Platform | Side effect |
| --- | --- | --- |
| Turn on EFS for workspace A | Claude Platform on AWS | Access Transparency turns on for A |
| Attach a customer-managed key to workspace B | Claude Platform on AWS | Access Transparency turns on for B |
| Turn off Anthropic Human Review for workspace C | Claude Platform | Access Transparency turns on for C |

The first two actions have the same effect on Claude Platform and on Claude Models on Google Cloud (Anthropic managed). The third is a trigger on those two platforms.

**Who performs the third action.** An Organization Admin does, and the option becomes available through acceptance of the EFS terms.

**Rollback plan.** There is none for Access Transparency. After any row above is carried out, the affected workspace keeps it permanently. Approve each row as a one-way change.

**Verification.** Ask the Anthropic account team which of the company's organizations and workspaces have Access Transparency. Doing so before the change gives a baseline, and repeating it afterward confirms the result.